Where an application calls Claude decides whether "upload once, reference by ID" is an option. On Amazon Bedrock it is not, and on Google Vertex AI it is not either. A team whose TypeScript service is deployed against one of those two platforms has to leave `client.files.upload` and `file_id` references out of its design, because both belong to the Claude Files API, which neither platform offers.